Twelve protocol sections are written across three steps before a file ready for stakeholder review is created in Step 5 (Generate Protocol). Foundation, design and population, sections 1-6, come from Step 2 (Protocol Foundation). Intervention details, sections 7-8, come from Step 3 (Protocol Intervention). Assessments, statistics and operations, sections 9-12, come from Step 4 (Protocol Operations). These steps follow the initialization and research of Steps 0 and 1, and together they make up Full Protocol Mode in Anthropic's clinical-trial-protocol-skill, part of the anthropics/healthcare repository.